Three tries is the most that one event gets at one Claude Managed Agents (beta) webhook endpoint, and the waits between them follow jittered exponential backoff of 5 to 120 seconds. Whether a further try happens depends on your reply. A failure such as a 503 is retried and counts against the endpoint. A redirect (`3xx`) gets no retry, because it disables the endpoint on the first attempt. The reply that acknowledges the event is any `2xx` status.